Sam follows a colleague's screenshot of the MCP Inspector's TUI client, the terminal interface for Model Context Protocol (MCP) servers, but his own screen shows fewer tabs. He wonders whether his installation is broken.

The TUI shows some tabs conditionally, under two rules. Auth, Network, and Console appear only for the transports they apply to: Auth and Network concern HTTP and SSE servers, and Console shows `stderr` from a stdio server process.

Four other tabs appear only once a connected server supports the matching feature:

- Subscriptions needs resource subscriptions.
- Skills needs the skills extension.
- Tasks needs Tasks support.
- Events needs the Events extension, plus a modern-era connection (`protocolEra: "modern"` on the server's entry), since that extension exists only on the 2026-07-28 protocol and later.

Sam's server uses stdio and isn't connected yet, which accounts for the difference. He presses `c` to connect.